Kenji is a consultant preparing step-by-step instructions for a client's developers. He already knows which Apollo documentation page matters, but he wants his AI agent to work from the whole page so that its advice is thorough.

Apollo GraphOS Tools, the hosted MCP server that the Claude marketplace lists as "GraphOS MCP Tools," has a tool for this called Docs Read, with the identifier `ApolloDocsRead`. It retrieves the full content of any Apollo documentation page in Markdown form. The stated purpose is to let agents give complete, detailed guidance. It differs from its companion tool, Docs Search (`ApolloDocsSearch`), which queries across the documentation to find relevant material. Kenji's agent would use `ApolloDocsRead` to pull in the entire text of the page he has in mind.